When a teacher requests tiered or leveled student materials from the `k12-lesson-plan-creation` skill in Anthropic's anthropics/k12-teacher-skills repository, any wording about level is confined to the documents written for the teacher. The student materials carry letters instead. The version below grade level is labeled Group A, the one at grade level Group B, and the one above grade level Group C.